The knowledge-synthesis skill in Anthropic's enterprise-search plugin rates source types by authority as one way of judging confidence in search results. At the top is an official wiki or knowledge base, ranked highest because it is curated and maintained. Final versions of shared documents rank high, being intentionally published, and email announcements rank high as formal communication. Meeting notes rank moderate-high because they may be incomplete.